The `xlsx` skill in the Excel demo of Anthropic's claude-agent-sdk-demos repository requires documentation for hardcoded values in financial models. The note goes in a comment, or in cells beside the value if it is at the end of a table. The format is "Source: [System/Document], [Date], [Specific Reference], [URL if applicable]". One of the skill's examples reads "Source: Company 10-K, FY2024, Page 45, Revenue Note, [SEC EDGAR URL]".